Oksana maintains an internal build assistant pinned to an older release of the TypeScript Agent SDK. When the session is initialized a second time with an updated set of hooks, the old hooks keep running, and the initialize response says nothing about it.

Her pinned version is the cause. Before Agent SDK v0.3.238, the initialize response (`SDKControlInitializeResponse`) never carried the `hooks_applied` field, and Claude Code ignored `hooks` on every repeated initialize.

Upgrading `@anthropic-ai/claude-agent-sdk` to v0.3.238 or later gives her `hooks_applied`, a boolean reporting whether Claude Code registered the hooks in the request. From that version, a repeated initialize sent over the CLI's stdin replaces the earlier hooks and returns `true`. A repeated initialize sent to a remote session still has its hooks ignored and returns `false`.